The `waypoint_files` object in the example metadata template of Anthropic's clinical trial protocol skill (`anthropics/life-sciences`) maps three keys to the files that hold the protocol's parts:

```json
"waypoint_files": {
  "foundation": "02_protocol_foundation.md",
  "intervention": "03_protocol_intervention.md",
  "operations": "04_protocol_operations.md"
}
```

Elsewhere in the same template for `waypoints/02_protocol_metadata.json`, `enrollment_target` is filled from the `adjusted_n_total` value of the sample size calculation, and `regulatory_pathway` takes either IDE (Investigational Device Exemption) or IND (Investigational New Drug).